**Decision guide: RAG, self-improvement or evaluation for Text to SQL?**

The Claude Cookbook's Text to SQL guide (Python, published September 23, 2024) layers several techniques on top of a prompt that asks Claude to convert a question into SQL. Each one answers a different problem.

**The schema is too big or complex to include in every prompt.** Choose Retrieval Augmented Generation (RAG). The schema is searched with the user's question, and Claude receives just the entries that are most relevant. This decides what Claude sees before it writes any SQL.

**Generated queries sometimes fail when run.** Choose query self-improvement, a loop that executes the SQL and, after a failure, has Claude analyze the error and produce a revised query. It responds to syntax errors and other execution problems, refines the output step by step, and makes a valid, executable query more likely. It acts after the SQL has been written.

**Both problems occur.** The techniques combine. In the guide, `generate_prompt_with_self_improvement(query, max_attempts=3)` begins with the RAG prompt and falls back on error feedback only when needed.

**Queries run cleanly but the answers are doubtful.** The retry loop offers no check here. Its single trigger is an exception during execution, and a query that completes without one is accepted. SQL can be written correctly and still fail to give the right answer, or it can work without being the best way to get the result. For these concerns the guide turns to an evaluation framework built with Promptfoo, an open source LLM evaluation toolkit.

| Symptom | Technique |
|---|---|
| Full schema is impractical to send | RAG over the schema |
| SQL raises errors on execution | Self-improvement loop |
| SQL runs, correctness is uncertain | Evaluation |

When adopting the loop, set `max_attempts` according to the use case and performance requirements, and handle the `None, None` it returns when no attempt succeeds.